**Handling organization invites from Python**

An organization invite can be created, fetched, listed or deleted with the Anthropic Python SDK's beta methods, but no method edits an existing one. Creating (POST) and listing (GET) use /v1/organizations/invites, while fetching (GET) and deleting (DELETE) use /v1/organizations/invites/{invite_id}. A created or fetched invite is a `BetaOrganizationInvite`, a listing is a `SyncPage[BetaOrganizationInvite]`, and a deletion yields `InviteDeleteResponse`. The resource that carries these operations is `client.beta.organization.invites`.

```python
invites = client.beta.organization.invites
new_invite = invites.create(**params)
listing = invites.list(**params)
found = invites.retrieve(invite_id)
removal = invites.delete(invite_id)
```